**Q: Am I right that Anthropic's on-call Claude checks a fix using largely the tools it investigated with?**

Yes. In the CI on-call setup that Sachin Malhotra described on August 18, 2026, Claude verifies that a fix worked as intended with many of the same MCP Connectors and tools from its investigation. Those connectors link Claude Tag to systems such as Grafana, the log store, PagerDuty, GitHub and Kubernetes. The standing instructions in oncall.md, the root instruction file, also tell Claude to write a post-mortem to lessons.md, its running incident log, and for the handoff SITREP, or situation report.